Git-synced updates to organization-owned plugins can wait for their content scan, and members keep the version they already have during that wait. Announced on December 18, 2026, the change reaches organizations gradually. For Plugins API code, the consequence is that the newest version isn't necessarily the served version, meaning the one members get. Code that treats the newest version as served needs updating.